Buttons appear in a Zoom chatbot message when its `body` array includes an element whose type is `actions`, according to the chatbot example in the partner-built Zoom plugin for Claude (repository anthropics/knowledge-work-plugins). Three properties describe each button in `items`: `text`, `value` and `style`. A button defined without a style receives 'Default':

```javascript
items: buttons.map(btn => ({
  text: btn.text,
  value: btn.value,
  style: btn.style || 'Default'
}))
```

This mapping is done inside `sendMessageWithButtons`, found in `utils/chatbot.js`.